When a request to add a service account to a workspace through the Claude API fails with HTTP 403, look at `error.details.error_code` in the response body. In addition to the general HTTP errors possible on any method, Create Service Account Workspace Member (`POST /v1/organizations/workspaces/{workspace_id}/service_accounts`) has one specific code reported in that field with status 403, and that code is `sandbox_egress_restricted`.